**Returning parsed JSON or raw text from an MCP resource in Python**

To hand callers parsed data for JSON resources and an untouched string for other text, a Python client for the Model Context Protocol (MCP) nests two conditions. The inner one compares `resource.mimeType` with `"application/json"` and, on a match, returns `json.loads(resource.text)`. Without a match, `resource.text` is the return value. The outer condition guards both paths by confirming that the resource is an instance of `types.TextResourceContents`.

```python
resource = result.contents[0]
if isinstance(resource, types.TextResourceContents):
    if resource.mimeType == "application/json":
        return json.loads(resource.text)

    return resource.text
```